# Porting hooks between the TypeScript and Python Claude Agent SDKs

Hooks in the Claude Agent SDK come in two forms. SDK callback hooks are functions registered in application code, while shell command hooks are defined in settings files such as `.claude/settings.json`. The distinction matters most for the two session events, `SessionStart` and `SessionEnd`.

A TypeScript application can register either event as a callback. The Python SDK's `HookEvent` type leaves them out, so a TypeScript session callback has no direct Python counterpart, and in Python those events exist only as shell command hooks. For initialization logic that should remain a Python callback, the substitute trigger is the first message that `client.receive_response()` delivers.

Moving a hook into a settings file makes it depend on which files the application loads. That is governed by `settingSources` in TypeScript and `setting_sources` in Python. An application that sets the option must list the source containing its hooks. Both of the following load `.claude/settings.json`, hooks included:

```typescript
const options = {
  settingSources: ["project" as const]
};
```

```python
options = ClaudeAgentOptions(
    setting_sources=["project"],
)
```

Confirming that a ported hook ran takes some care. A hook may return `systemMessage`, a message for the user, and on Claude Code v2.1.227 or later that text can appear in the message stream as an `SDKInformationalMessage`. Whether it appears depends on the event, so its absence does not settle the question. An application that needs hook decisions reliably should log them separately or use a dedicated output channel.